A test engineer already checks his company's web API responses with an off-the-shelf schema validator. Asked to cover the team's Model Context Protocol (MCP) tools too, he expects to write a special validator for protocol quirks.

SEP-2106, an MCP proposal created on 2026-01-06 and now Final, aims to spare him that work. Its stated goal is that generic JSON Schema validation libraries work without MCP-specific customization, so developers can reuse the JSON Schema knowledge and tooling they already have. This aligns MCP with industry standards such as OpenAPI 3.1, which uses JSON Schema 2020-12.

Under the proposal, a tool's `outputSchema` is any valid JSON Schema 2020-12 object, and `structuredContent` is the JSON value that conforms to it. He can validate one against the other with a generic library. The `inputSchema` for arguments keeps one rule, a required `type: "object"`. The current MCP specification holds the authoritative requirements.